An interview-practice platform already lets Claude read and patch candidates' solutions. Its developer now wants a fresh test file next to each solution and is sketching a separate home-made "save file" tool for that purpose.

No extra tool is needed. Claude's text editor tool, declared with type `text_editor_20250728` and name `str_replace_based_edit_tool`, includes a `create` command for making new files. Claude names the destination in `path` and supplies the content in `file_text`. For a solution called `primes.py`, the `input` of Claude's `tool_use` block could be this, with the content shortened:

```json
{
  "command": "create",
  "path": "test_primes.py",
  "file_text": "import unittest\nimport primes\n..."
}
```

Because the tool is client-side and runs in the developer's environment, the platform's own code writes `file_text` to `path` and reports back in a `tool_result` block.